**`onCompleteFuture()`: react with `whenComplete` or wait with `join`**

`onCompleteFuture()` is chained onto `subscribe()` for an asynchronous Claude API stream in the Anthropic Java SDK, and it returns a future representing the stream's end. You have two ways to use it. With `.whenComplete((unused, error) -> ...)`, a null `error` signals success and a non-null `error` signals failure. With `.join()`, the code waits until the stream is done. This example takes the first route, and `params` is a `MessageCreateParams`.

```java
client.async().messages().createStreaming(params)
    .subscribe(chunk -> IO.println(chunk))
    .onCompleteFuture()
    .whenComplete((unused, error) -> {
        if (error != null) {
            throw new RuntimeException(error);
        } else {
            IO.println("No more chunks!");
        }
    });
```